A retired nurse subscribes to Claude Pro and wants help finding health charities. She has never signed up with Benevity and assumes that a nonprofit database will demand a login she does not have.

She can use the Benevity connector as she is. The connector, which gives Claude access to Benevity's database of nonprofit organizations, is available to all users on paid Claude plans: Pro, Max, Ultra, Team, or Enterprise. It requires no Benevity account and no authentication. Her Pro subscription qualifies, so she opens Settings > Connectors, selects Browse connectors, picks Benevity, and follows the instructions to enable it.